**How to join the Development Partner Program on prepaid billing**

Joining Anthropic's Development Partner Program means voluntarily sharing your organization's Claude Code sessions so that Anthropic can use them to improve its services, including model training. These steps are for accounts on prepaid billing, and they take place in Claude Console.

**Before you start**

- You must be an admin, and your organization must have authorized you to enter into agreements.
- Your account must not be on Anthropic's zero data retention agreement. Those accounts are ineligible, and the option to join does not appear in their settings.
- The choice is made for everyone. The setting covers all members of your organization, and every member will be informed that the organization has enrolled.

**Steps**

1. In your Claude Console account, go to Settings > Privacy controls.
2. Find the Development Partner Program section.
3. Click "Join."
4. Review the Service Specific Terms for the Development Partner Program. Anthropic asks you to agree to them after you click "Join."

**What to expect afterward**

Colleagues will be told about the enrollment, so it can help to let them know your plans first. You can explain that the program covers only Claude Code input and output tokens from the first-party Claude API. You can disable participation at any time, though anything already shared is retained for up to two years.